Closure of a Safety Case is permanent in Enterprise Frontier Safeguards (beta). A Safety Case is Anthropic's request that your team investigate a set of messages, and after its `status.type` becomes `closed`, it never goes back to `open`. Any response file that you write for it from then on is ignored by Anthropic. You can replace a response file only until Anthropic reads a valid one, so settle the `determination` before you write it.